**How to run chart code that Claude Opus 5.5 wrote: the last step of "Using Haiku as a sub-agent"**

The Claude Cookbook recipe "Using Haiku as a sub-agent" (published March 13, 2024) uses the Anthropic Python SDK. Claude Haiku 5.5 sub-agents extract information from Apple's 2023 earnings PDFs, and Claude Opus 5.5 (`claude-opus-5-5`) then writes an answer with matplotlib code. Step 7, the final step, pulls that code out of the answer, prints the prose and executes the code to visualize the trend.

1. Mark the code in the prompt. The request to Claude Opus 5.5 says "Enclose the code within `<code>` tags", which gives the parser fixed markers to search for.

2. Define a helper that splits the reply at those markers:

```python
def extract_code_and_response(response):
    start_tag = "<code>"
    end_tag = "</code>"
    start_index = response.find(start_tag)
    end_index = response.find(end_tag)
    if start_index != -1 and end_index != -1:
        code = response[start_index + len(start_tag) : end_index].strip()
        non_code_response = response[:start_index].strip()
        return code, non_code_response
    else:
        return None, response.strip()
```

3. Call the helper on `generated_response`, the string that holds the text of the Opus reply. Print the prose, and run the code only if some was found:

```python
matplotlib_code, non_code_response = extract_code_and_response(generated_response)
print(non_code_response)
if matplotlib_code:
    exec(matplotlib_code)
else:
    print("No matplotlib code found in the response.")
```

4. Replace `exec` before production use. The recipe calls it for demonstration purposes only and warns that using `exec` on model-written code outside of a sandbox is not good practice. Model-generated code is untrusted, so a production system should execute it in a sandboxed environment.